Take a build call on the Messages API that receives two answers. The one in the `user` message immediately after the call has `status: "running"` and leaves the call open. The one sent minutes afterward lacks that status and closes it. By timing, these are a first result and a late result. By effect on the call, they are a running result and a final result. Those two pairs of terms classify `tool_result` blocks in async tools, a feature of select Claude models including Claude Fable 5.